"Building an AI-native revenue organization," Anthropic's guide to rolling out Claude across sales, explains how to measure ROI (return on investment) in three groups. The groups are efficiency, expansion and new capabilities. Together they make up the ROI measurement framework that the guide, published on September 15, 2026, offers to revenue leaders alongside its setup decisions and rollout plan.